A faculty senator is tired of suppliers claiming to share her university's values and wants to know what observable behavior would count as proof. Andrew Joncas, Syracuse University's Assistant Vice President of Enterprise Data and AI, pointed to specifics in Anthropic's case study on Syracuse's Claude deployment. He cited Anthropic's open publication of the MCP standard, which Syracuse uses for custom connections that retrieve data, and its willingness to share unflattering test results, as evidence of alignment with the university's values. Responsiveness mattered too. When Syracuse's team raised a need for enterprise-scale Claude Code quotas, Anthropic responded within a week with a beta program. Joncas contrasted being "heard and written down on a piece of paper" with someone who "comes back and actually gives you a solution."